Each trainee profile in a shipping port's crane-operator training app has a badge that should say whether the person has joined Claude yet. The app saved an ID when it sent the invitation, but it refreshes the badge by scanning the whole list for a matching email address.

One lookup is enough. For a Claude Enterprise organization, the Admin API endpoint `GET /v1/organizations/invites/{invite_id}` returns a single invite by its ID. The Python SDK method is `retrieve`:

```python
client = anthropic.Anthropic()

invite = client.organization.invites.retrieve("invite_01QrStUvWxYzAbCdEfGhIj")

print(f"email: {invite.email}")
print(f"status: {invite.status}")
```

The badge can display `status`; invites are `pending`, `accepted` or `expired`. The call requires an Enterprise Admin API key with the `read:members` scope, so the profile page needs no write access. A key with the read-only `read:org_audit` scope also works for this `GET` request.